**Q: I'm documenting our Claude integration endpoint by endpoint. Which call do the data handling terms for automatic compaction actually cover?**

They cover `/v1/messages` used with `context_management`. That is the Messages API request shape for threshold compaction, the beta feature that summarizes older context at a token threshold and that you enable with a `compact_20260112` edit in `context_management.edits`. For that endpoint and parameter, record these terms: the feature is eligible for zero data retention (ZDR), with restrictions applying to Covered Models, and it is not HIPAA eligible. You can also note that server-side compaction results are returned and round-tripped statelessly through the API response.